An architecture firm uses self-hosted Claude Managed Agents to draft material schedules. After a rollback, the firm paused automatic removal of old session files for three weeks. The administrator is ready to bring back the 7-day limit and assumes that every session will get a fresh week.

That assumption is wrong. Idle cleanup deletes a session's `/workspace` files once it has been idle for the set limit, and days with cleanup off count as idle time. A session untouched for those three weeks is already past 7 days. Within minutes of applying the limit, the firm can lose the `/workspace` files of every session that is past it.

The order is therefore fixed: copy the files you want to keep, and only then restore the limit (`dispatcher.retentionDays` on Kubernetes, `CMA_SANDBOX_WORKSPACE_KEEP` on Docker Compose). Restore it only when you run a release later than 0.17.x and any post-restore wait has ended.